A web developer stays in one folder all day but edits his `.env` often, and he wants Claude Code to refresh its environment variables when that file changes. Reloading on directory changes wouldn't match how he works. The `FileChanged` hook, a shell command that Claude Code runs when a watched file changes, reacts to specific files. Its `matcher` lists the filenames to watch, separated by `|`:

```json
{
  "hooks": {
    "FileChanged": [
      {
        "matcher": ".envrc|.env",
        "hooks": [
          { "type": "command", "command": "direnv export bash > \"$CLAUDE_ENV_FILE\"" }
        ]
      }
    ]
  }
}
```

This watches `.envrc` and `.env` in the working directory and rewrites `CLAUDE_ENV_FILE`, which Claude Code runs before each Bash command. He should write real filenames there: when Claude Code builds the watch list, it splits the value into literal names and doesn't evaluate it as a regex.